# The `room:write:admin` scope for Zoom Rooms

The Zoom plugin in Anthropic's `anthropics/knowledge-work-plugins` repository (under `partner-built/zoom-plugin`) is a Claude plugin for planning, building and debugging Zoom integrations. Its oauth skill includes a reference of classic OAuth scopes that pairs each scope with its associated APIs. That reference describes `room:write:admin` as "View and manage all users' Zoom Rooms information".

The first group of APIs concerns the rooms themselves. The scope covers adding and deleting a Zoom Room, updating a room's profile and settings, and updating the Zoom Room account profile and account settings. It also includes changing the Zoom Rooms app version, using Zoom Room controls, configuring Zoom Room Controller Apps, and deleting a Zoom Room user device.

A second group organizes rooms. Locations can be added and deleted, their settings, profile and structure can be updated, and both a room's location and a location's assigned parent can be changed. Device profiles have create, get, update and delete APIs. Tags can be created, edited, deleted, assigned to one room or assigned by location ID, and un-assigned from a room.

The third group handles content and calendars. For Digital Signage, the scope reaches content items, content folders, URLs, image or video files, library playlists, the rooms to which those playlists are published, and E911 digital signage. It also covers folders and content in the Zoom Rooms background image library. On the calendar side, it lists adding a calendar resource to a calendar service, deleting a calendar resource, deleting a calendar service, and starting the calendar service sync process.